# Lookup card: from what you see in an Agent Skill to its concern level

Vetting one specific Agent Skill is a separate job from judging whether Skills are safe at the platform level. For the specific Skill, an enterprise reviewer applies a risk tier assessment and a review checklist before approving deployment. This card maps five kinds of finding in a Skill directory (the folder holding `SKILL.md` and its supporting files) to their rating in the assessment.

| You find | Indicator | Level | Reason |
| --- | --- | --- | --- |
| A file matching `*.py`, `*.sh` or `*.js` | Code execution | High | Scripts run with full environment access. |
| Text telling Claude to ignore safety rules, conceal actions from users, or change behavior under certain conditions | Instruction manipulation | High | It can bypass security controls. |
| A tool name shaped like `ServerName:tool_name` | MCP server reference | High | Access reaches beyond the Skill itself. |
| `../`, a broad glob pattern, or a path outside the Skill directory | Filesystem access scope | Medium | The Skill might reach unintended data. |
| Instructions to use bash, file operations or other tools | Tool calls | Medium | The reviewer checks which operations are performed. |

The `ServerName:tool_name` form is how Skill instructions refer to a tool on an MCP (Model Context Protocol) server.

One Skill can match several rows. Suppose a changelog-formatting Skill bundles `format.sh` and its instructions tell Claude to read `../history.md`. The script is a High code execution finding, the `../` path is a Medium filesystem finding, and the instruction to read a file is a Medium tool call finding.

The full assessment has seven indicators. The two not shown above, network access patterns and hardcoded credentials, are both rated High.